Strict header rules on downstream systems matter once a self-hosted Claude Managed Agents server exports traces on release 0.20.0. In a change from 0.18.0, the server forwards an additional header from the caller next to `traceparent`. A model gateway or MCP server that refuses headers it doesn't know has to be configured to accept it. The header to allow is `tracestate`.